Custom agent loops, single requests, streaming chat, structured outputs, tool use, prompt caching and batch processing all belong to Anthropic's primary surface, the Messages API. A different set of needs points elsewhere: a sandbox for each session, agent configs that persist, tools executed on Anthropic's hosting, and a stateful agent that the server manages. Those are the traits of the Anthropic-hosted surface called Claude Managed Agents, currently in beta.